Token counting, the feature that measures a message's input tokens before it is sent to Claude, is supported by all active models on the Claude API. Its status is stable on the Claude API, Amazon Bedrock, Amazon Bedrock (bedrock-runtime), Claude Platform on AWS, Claude Models on Google Cloud (both Anthropic managed and Google managed), and Microsoft Foundry. On bedrock-runtime, the feature is provided through Amazon Bedrock's `CountTokens` API.